**What happens to the inference location pin when I update a Managed Agents agent to a new model without mentioning it?**

One of two things. `inference_geo`, held in the agent's `model` field, pins where inference runs. Ordinarily, an update to a new model that omits it removes the pin from the agent. The exception is an agent that lists other agents with the same pin: there the API returns a 400 error. Avoid both outcomes by sending the pin in the update, for example `"inference_geo": "us"` in the Python `model` object. In Java and PHP the name is `inferenceGeo`, and in C# and Go it's `InferenceGeo`. This applies to Claude Managed Agents, which is in beta.